**A missing `thinking` block with no error on Claude 4.5 and earlier models**

A Messages API call to a Claude 4.5 or earlier model asks for extended thinking and succeeds, yet the response's `content` has no `thinking` block. Check the last entry in `messages`. If its role is `assistant`, it's a prefill, text that Claude picks up and continues. When a prefill appears together with `thinking.type` set to `enabled`, the Claude API accepts the request and handles it as though thinking were turned off.